A response file in a photo-printing company's S3 bucket was overwritten on Tuesday, and the team lead wants Monday's text back. She can open the current file but can't list or fetch older copies.

Her IAM policy has the base read permissions for Transcripts and Safety Cases under Enterprise Frontier Safeguards (EFS, in beta) customer-owned storage on Claude Platform: `s3:GetObject`, `s3:ListBucket`, and `kms:Decrypt` on the key. Reading earlier versions takes two additional actions:

```
s3:GetObjectVersion
s3:ListBucketVersions
```

Add them to her own IAM policy with the same limits as the read permissions, meaning only `transcripts/`, `review-cases/`, `review-responses/`, `review-summaries/`, and `review-notices/`. Don't open any other prefix, and leave the resources created by the setup file as they are.